# Design note: which delivery channel each managed key honors

An organization can deliver Claude Code settings from the machine itself, through an MDM policy or a managed settings file, or remotely as server-managed settings. Three keys treat those channels differently, so our rollout places each one deliberately.

**`sshHostCommands`** adds Claude Desktop SSH connections whose host comes from a command. It is unset by default, only the desktop app reads it, and it can live in user or managed settings. Managed entries come from one managed settings file or MDM policy on the computer, and a server-managed copy is ignored. Decision: ship it on the machine.

**`allowedAdminConsoleOrgUUIDs`** (Claude Code v2.1.336 or later) names the Enterprise Admin Console organizations whose settings the machine accepts. It belongs in the MDM policy when one exists, and in a managed settings file otherwise. Four placements are ignored: HKCU, server-managed settings, `policyHelper` output, and any source that sets `forceLoginOrgUUID` too. Although the key itself can't arrive from the server, it affects what does: from v2.1.337, the list should also include every claude.ai or Claude Console organization whose server-managed settings are meant to apply in full on that machine. Decision: ship it in MDM and keep `forceLoginOrgUUID` out of that policy.

**`allowedProviders`** (v2.1.285 or later) limits the services used to reach Claude, and it works from either channel. When both the machine's admin sources and the server supply a list, the machine's list stays in force and a session is limited to providers found on both. The server can therefore tighten the machine's choice but can't expand it. A list that exists only on the server covers just the sessions that fetch server-managed settings. Decision: put the widest acceptable list on the machine and use the server list for narrowing.